**Enforcing organization rules when a runner uses your cloud provider**

Suppose an Owner has set a policy in Claude Code admin settings, and a session in a self-hosted environment ignores it. If the runner, the process that executes sessions on your infrastructure, is configured for Amazon Bedrock or Google Cloud's Agent Platform, that outcome is expected: such sessions get neither those organization policies nor server-managed settings from claude.ai. The place for rules you depend on is the managed settings file in the runner image. Self-hosted environments are a public beta feature of Team and Enterprise plans.